"It compiles, it starts, and then I can't tell what it's doing," a graduate student says of the C++ meeting recorder she is writing for her lab. Her program uses the Zoom Windows Meeting SDK, which reports events through callbacks, the methods in her code that the SDK calls. She cannot see which of them run.

The Windows Meeting SDK troubleshooting checklist in the partner-built Zoom plugin (GitHub repository anthropics/knowledge-work-plugins) recommends enabling debug output, and it says how: "Add `std::cout` to all callbacks". For her, that means a print statement in every callback she has implemented, including those of `IAuthServiceEvent` and `IMeetingServiceEvent`. Each callback that fires then prints a line.

If some of them stay silent, the checklist's related documentation includes Windows Message Loop (`windows-message-loop.md`), which it describes as covering "Why callbacks don't fire".